Reading a web page in Claude Code can be delegated rather than done in the main conversation. Claude uses the Agent tool, which spawns subagents, to hand over a URL together with a question about that page. The recipient makes the WebFetch call, reads what comes back, and replies to Claude with an answer. This built-in page-reading subagent is named `web-fetch`.